Kepler Finance is a research platform for financial services made by the startup Kepler. Analysts use it to ask questions in plain English, and they receive answers that are instantly verifiable. Two parts power the platform. One is Kepler's deterministic infrastructure, which acts as a trust and verification layer for AI. The other is Claude, Anthropic's model, which serves as the reasoning and interpretation layer.